A finance analyst who knows a little shell scripting wants September's Claude token numbers and first typed the start date as `2026-09-01`, with no time or zone. The Claude API endpoint he is calling, `GET /v1/organizations/analytics/usage_report`, expects `starting_at` as a timezone-aware RFC 3339 timestamp, such as `2026-09-01T00:00:00Z`. Because it is a GET endpoint, the value is a query parameter, which cURL passes with `-G` and `-d`:

```bash
curl -G https://api.anthropic.com/v1/organizations/analytics/usage_report \
    -H 'anthropic-version: 2026-10-21' \
    -H "Authorization: Bearer $ANTHROPIC_API_KEY" \
    -d 'starting_at=2026-09-01T00:00:00Z'
```

The start must be no earlier than `2026-01-01T00:00:00Z` and, on the first page, on a UTC day no more than 456 days before the current UTC day. The report requires a Claude Enterprise plan and a key with `read:analytics`. It is legacy, and new integrations should use `GET /v1/organizations/analytics/usage`.